Losing a customer's refresh credential in Linked billing (Claude Platform OAuth, beta) has a costly remedy: you unlink the customer, and they link again. That credential, which obtains new access tokens, is issued only when the approval asked for `offline_access`. It accompanies the customer's own short-lived token, distinct from your service account's, which bills that one customer for up to 1 hour. Store the pair as secrets when the code exchange returns them as `refresh_token` and `access_token`.